`client.beta.environments.work.poller()` yields claimed work items from a self-hosted environment's queue in the Python SDK for Claude Managed Agents (beta). The example webhook handler iterates over it with `async for` on an `anthropic.AsyncAnthropic` client to drain the queue. Besides the environment ID and key, it sets `block_ms=None`, `reclaim_older_than_ms=2000`, `drain=True` and `auto_stop=False`.

```python
async for work in client.beta.environments.work.poller(
    environment_id=environment_id,
    environment_key=environment_key,
    block_ms=None,
    reclaim_older_than_ms=2000,
    drain=True,
    auto_stop=False,
):
    ...  # pass work to handle_item()
```